**Sample prompt for subagent usage**

Anthropic's sample prompt for subagent usage is a short instruction for reducing excessive delegation by Claude, a pattern seen in Claude Opus 4.6. Subagents are specialized agents that Claude hands work to. The prompt states explicitly when they are warranted and when Claude should do the work itself. Add it if you are seeing more subagent use than the tasks call for.

```text
Use subagents when tasks can run in parallel, require isolated context, or involve
independent workstreams that don't need to share state. For simple tasks, sequential
operations, single-file edits, or tasks where you need to maintain context across steps,
work directly rather than delegating.
```